A newer last-changed timestamp on a Claude Tag Slack channel is a signal to read the channel again, and it is not proof that a setting is different. Every setting change advances it, but so can changes to things that appear in no response. A Bundle being attached or detached leaves it in place unless something else also changes. In Anthropic's Terraform provider (public beta), this timestamp is the read-only `updated_at` of `anthropic_beta_claude_tag_slack_channel`.

```hcl
locals {
  last_change = data.anthropic_beta_claude_tag_slack_channel.example.updated_at
}
```